# Triggers and permissions compared: three Claude Code Action workflows

The solutions guide for Claude Code Action (`docs/solutions.md` in `anthropics/claude-code-action`) includes workflows for issue triage, API documentation sync and security review. All three call `anthropics/claude-code-action@v1` and request `id-token: write`, yet they start on different events and hold different permissions.

| Workflow | Purpose | Trigger | Permissions besides `id-token: write` |
|---|---|---|---|
| Issue Auto-Triage and Labeling | Categorize and prioritize new issues | `issues`, `types: [opened]` | `issues: write` |
| Documentation Sync on API Changes | Keep docs up to date when API code changes | `pull_request`, `types: [opened, synchronize]`, with `paths` | `contents: write`, `pull-requests: write` |
| Security-Focused PR Reviews | Deep security analysis for sensitive repositories | `pull_request`, `types: [opened, synchronize]` | `contents: read`, `pull-requests: write`, `security-events: write` |

Triage is the only one of the three that responds to issues, and its expected output is issues that end up labeled and categorized automatically.

Both pull request workflows fire when a PR opens and on `synchronize`, which signals new commits. Documentation sync alone adds a path filter, so it is tied to files matching `src/api/**/*.ts` or `src/routes/**/*.ts`. The security example has no such filter.

The two also differ on repository contents. Documentation sync has write access because Claude commits the doc updates. To that end it checks out `${{ github.event.pull_request.head.ref }}` with `fetch-depth: 0` and allows `Read,Write,Edit,Bash(git:*)`. The security review only reads contents, and it is the sole workflow of the three that asks for `security-events: write`. Its example also carries a commented-out `track_progress: true`, an optional setting for visual progress tracking.